The invention-intake skill in the ip-legal plugin of Anthropic's claude-for-legal repository requires that every DECLINE verdict on an invention disclosure be backed by a concrete reason the inventor can understand. "Not patentable" is not an acceptable decline reason. The skill's example of an acceptable one names the disclosure that barred the invention and when the US one-year bar ran: "barred by your paper at NeurIPS 2023 — the US one-year bar ran in December 2024."